# The AI Companion Controller in Zoom's Native Meeting SDKs

An application that embeds Zoom meetings on Android, iOS or the desktop works with AI Companion, Zoom's set of AI features, through an object called `InMeetingAICompanionController`. The AI Companion Integration guide in the partner-built Zoom plugin (anthropics/knowledge-work-plugins) shows how two platforms obtain it.

On Android the path begins at the SDK instance and passes through the in-meeting service:

```java
ZoomSDK.getInstance().getInMeetingService().getInMeetingAICompanionController();
```

In Swift on iOS, the starting point is the shared `MobileRTC` object and its meeting service:

```swift
MobileRTC.shared().getMeetingService()?.getInMeetingAICompanionController()
```

Both examples then call `isAICompanionEnabled()` on the controller to learn whether AI Companion is turned on. The Android code stores the answer in a `boolean`, and the iOS code prints it. The Android example makes one further call, `getAvailableFeatures()`, which returns an array of type `AICompanionFeature[]`.

The guide identifies three feature constants. Smart recording highlights correspond to `SMART_RECORDING`. Generating a meeting summary corresponds to `SMART_SUMMARY`. Putting questions to AI Companion corresponds to `QUERY`.

The controller belongs to the Meeting SDK, and the guide places one restriction on that SDK in its table of limitations: "Meeting SDK does NOT support bots (use RTMS)". RTMS is the SDK that the guide assigns to live transcript streaming during meetings, and real-time access through it requires approval from Zoom.